**I'm pretty new to MongoDB and the query syntax still trips me up. Can I describe what I want in ordinary words and have the MongoDB Atlas (Managed MCP) plugin write the query?**

You can. The MongoDB Atlas (Managed MCP) plugin for Claude includes a skill called `mongodb-natural-language-querying`, which turns natural language into read-only MongoDB queries (`find`) or aggregation pipelines. To do this it draws on two kinds of context: the collection's schema and sample documents. Keep its scope in mind, since the skill is described as read-only: it generates queries for retrieving data. The plugin connects only to MongoDB Atlas clusters, and you sign in with your Atlas account to use it.